`drop(stream)`, Rust's standard way to drop a value, cancels a Claude API stream opened with the Anthropic Rust SDK (beta). The rule is not limited to streams: any request that hasn't finished is canceled when it is dropped. This example reads one event and then cancels the rest.

```rust
let mut stream = client.messages().create_stream(params).accumulate().await?;
let first = stream.try_next().await?;
drop(stream);
```